Read and Write Apple Notes is an extension listed in the Claude marketplace on claude.com. It allows Claude to interact with the Notes app on the user's macOS computer. The listing names four kinds of action that the extension enables in that app: creating notes, reading notes, updating notes and listing notes. Its one-line summary reads "Read, write, and manage notes in Apple Notes".